**Q: We're seeing `anthropic.sessions.*` spans in brand-new traces that none of our services started. Is something calling the Sessions API behind our backs?**

Not necessarily. The Claude API emits an `anthropic.sessions.<method>` OpenTelemetry span for each authenticated request to a Sessions API endpoint, and that covers more than the calls from your code. Requests that the platform sends on a user's behalf get a span too. Two examples are a message that someone sends in the Claude Console and a session that a scheduled deployment starts. Each of those platform-sent requests lands in a new trace, which matches what you are seeing.